Troubleshooting a refused tool call in the Claude Managed Agents beta starts with three candidate causes. The server, applying the `auto` permission policy, may have found the call high-risk; the event's `auto` evaluation then has `reason_code` `"high_risk"`. The server may have refused without deciding on the call, for example at a spend limit or with credits exhausted; that case has `reason_code` `"indeterminate"`. Or the tool may not be enabled in the session, so no policy was consulted and the event has no `evaluation` object. All three cases share the top-level value `evaluated_permission: "deny"`.